Priya was just promoted to IT lead at a logistics firm, and her manager asked her to set up different feature access for the warehouse and finance teams. She opens the settings and can't work out where this is done or whether she's allowed to do it.

What she needs is custom roles, which are available to organizations on the Claude Enterprise plan. They are managed at Organization settings > Roles. Three kinds of people can manage them: Owners, Primary Owners, and members whose custom role has the Identity & Access permission set to "Can manage." Priya doesn't have to become an Owner. If she holds a custom role with Identity & Access set to "Can manage," and her member role is set to "Custom" so that it applies, she can go to the Roles page and manage roles herself.